**A note saved in one public channel is not recalled in another**

After September 10, 2026, a note that Claude saved in one public channel stopped carrying over to other public channels, because notes became specific to each channel. Sharing continued for workspace notes. The Claude Code 2.1.268 release notes listed this as a change to how memory works in Claude Tag.